Priyanka capped every support agent's monthly AI spend and capped their group too. Yet the assistant answering questions in the team's busy Slack channels keeps working and spending, apparently untouched by those caps.

That assistant is Claude Tag (Claude in Slack, in beta), and the behavior is expected on Claude Enterprise. Claude Tag's channel work bills to the organization's usage balance rather than to individual seats, so per-user and group limits don't cap it.

It has its own control. Priyanka can set the Claude Tag spend limit at claude.ai/admin-settings/usage/claude-tag, and on the same page she can add optional per-channel limits, for instance for the busiest support channel.

Direct messages are the exception. When an agent sends a DM to Claude Tag, the usage bills to that sender's own seat instead of being treated as channel work.